**Q: I'd love a single key that opens Claude Code in the VS Code sidebar with my review request already typed. Possible?**

Yes, on Claude Code v2.1.330 or later. Bind a key to the command `claude-vscode.sidebar.open` and give the binding these arguments to prefill a new conversation:

```
"args": { "prompt": "Review this file" }
```

In the Claude Code VS Code extension, **Open in Side Bar** opens Claude in the sidebar and has no keyboard shortcut listed. Two related commands have none listed either: **Open in New Window**, which opens a new conversation in a separate window, and **Open in Terminal**, which opens Claude in terminal mode instead of the chat panel.